Marta leads engineering at a small logistics firm, and her team's policy is to avoid standardizing on tools that haven't reached a full release. She was writing a short history of the team's tooling and needed to record when Claude Code crossed that line and which models arrived with it.

The answer is version 1.0.0, released on May 22, 2025. That release made Claude Code generally available and also introduced the Sonnet 4 and Opus 4 models. It followed the 0.2.x series, including 0.2.125 one day earlier, on May 21, 2025.

To see whether a particular laptop was still on a 0.2.x build or had moved to 1.0.0 or later, Marta asked each developer to check the installed version:

```bash
claude --version
```